**Delete RBAC Group (Claude API)**

Delete RBAC Group is the Claude API endpoint that removes one RBAC Group. The request uses the DELETE method, with the group's ID in the path:

```
DELETE /v1/organizations/rbac_groups/{rbac_group_id}
```

It belongs to the RBAC Groups API, which only Claude Enterprise organizations can use. A group provisioned by an identity provider (source type `"scim"`) cannot be deleted this way while a directory is connected.